**In Flask I always call `request.get_json()` first. Can't I dump that back to a string and give it to `unwrap()`? It's the same JSON.**

It has the same meaning but not necessarily the same bytes, and bytes are what count. A Managed Agents webhook delivery is HMAC-signed, and re-serializing the JSON changes the bytes and breaks the MAC (message authentication code). Flask's `.get_json()` and Express's `.json()` are both routes into this problem.

Give `client.beta.webhooks.unwrap()` the raw request body. In Python with Flask:

```python
event = client.beta.webhooks.unwrap(
    request.get_data(as_text=True),
    headers=dict(request.headers),
)
```

You lose nothing by skipping `.get_json()`, because `unwrap()` returns the parsed event.